A bakery owner canceled his Claude Max plan a month ago and only now remembers that his banks are still connected. The page where he used to manage them no longer opens.

That page is Personal Finance, a beta on Pro, Max, and Ultra plans in the US, and banks linked there stay linked after a paid plan ends. He can still remove them from the web:

1. Click "Customize" in the sidebar. Some accounts see "Plugins" instead.
2. Click "Connectors."
3. Open "Plaid," the network Claude uses to reach banks, if it is listed.
4. Click the button that starts with "Unlink," and confirm.

When "Plaid" doesn't appear in the list, he has two alternatives: disconnect Claude at my.plaid.com, Plaid's own site for his connections, or contact Support.